Model coverage for direct prompting gives a Google Cloud developer no reason to prefer one managed option over the other. With Anthropic as the manager, the Messages API is Available for all models, and with Google as the manager the status reads the same. The Messages API is the interface that takes prompts and returns Claude's responses. The two options are the Anthropic managed and Google managed versions of Claude Models on Google Cloud.